**I grepped for "thinking" and nothing in our repo filters those blocks. Could we be dropping them anyway?**

Yes, through a generic rule that skips empty content. On Claude API models with preserved thinking, such as Claude Fable 5.1, a `thinking` block's `thinking` text is empty by default, and the `signature` carries the reasoning. A blank block is normal and has to be kept.

A serializer that discards blocks with no text is therefore filtering thinking, just as much as code that explicitly removes `thinking` or `redacted_thinking` blocks. The effect can be a rejection: kept blocks must form a contiguous window of the original sequence, so removing one from the middle fails the block after the gap. Check serializers and cleanup helpers for emptiness tests, and replay the blocks verbatim.